The reach of Enterprise Frontier Safeguards (EFS) through a platform, meaning a company that serves Claude to its own customers, excludes two groups. One is customers who must be eligible but aren't: their requests go through a separate workspace with EFS off. The other sits one step further away. If the platform's customers serve Claude to customers of their own, those downstream customers can't get EFS through the platform. EFS for customer traffic is in beta and stores safety data in a bucket that the platform or its customer holds.